Trello has a listing in the Claude marketplace, at claude.com/marketplace/plugins/trello, under the tagline "Get things done in Trello". The listing describes a Trello MCP server, the component that connects Claude to Trello, which lets Claude interact with a user's Trello boards, cards and tasks through natural language. Once the server is configured, the listing says, a user can manage to-dos without having to switch between tabs.